Agent productivity looks at how many tickets support agents can handle effectively once a routing solution has been implemented. For a project that routes tickets with Claude, or with a method that uses no LLM, it is tracked as tickets resolved per agent per day or per hour. Improved routing should raise the number, and the goal is a gain of 10–20 percent after the new routing system is in place.